**After reverting a CA change, one host may not have caught up. What goes on the list?**

*Last month we swapped the certificate authority on our Claude Enterprise MCP tunnel, hit trouble, and returned to the original. I'm unsure whether the added host was reverted. Now I'm building the expected list for a tunnel check.*

Include the new certificate authority's (CA's) fingerprint. After a return to the old CA, the new one belongs on the list whenever a proxy might still serve a certificate that it issued, and that includes a proxy on an added host. You don't need proof, because "might still serve" is the test. The Owner then has it when comparing your list with **Certificates** on the tunnel's page.